**`ant beta:worker poll` for a local experiment**

`ant beta:worker poll` starts a local, experimental worker for a self-hosted Claude Managed Agents server. Open a new shell where `ANTHROPIC_API_KEY` isn't set, which keeps the server API key out of the worker's variables. Run the three `export` lines that `cma-server-admin bootstrap` printed. Then use the commands below, not the start command in the bootstrap output. The `mkdir -p` line is needed because the worker doesn't create its working directory.

```bash
mkdir -p "$HOME/cma-workspace" "$HOME/.config/cma"
cat > "$HOME/.config/cma/worker.inputrc" <<'EOF'
$include /etc/inputrc
set disable-completion on
EOF
histchars= HISTFILE=/dev/null INPUTRC="$HOME/.config/cma/worker.inputrc" \
  ant beta:worker poll --workdir "$HOME/cma-workspace"
```